**Q: What params does every MCP request share? I'm reading the 2026-07-28 spec and want the minimum base shape.**

In the Model Context Protocol (MCP) specification version 2026-07-28, the shared base is `RequestParams`, the common params for any request. It has exactly one field, `_meta`, and that field is required. Its type is `RequestMetaObject`, the request-specific metadata object.

```ts
interface RequestParams {
  _meta: RequestMetaObject;
}
```

There is no `?` after `_meta`, so a request cannot leave it out. Inside it, `"io.modelcontextprotocol/protocolVersion"` and `"io.modelcontextprotocol/clientCapabilities"` are required keys, and clients SHOULD also send `"io.modelcontextprotocol/clientInfo"` unless configured not to. A typical value looks like this:

```json
{
  "_meta": {
    "io.modelcontextprotocol/protocolVersion": "2026-07-28",
    "io.modelcontextprotocol/clientInfo": {
      "name": "ExampleClient",
      "version": "1.0.0"
    },
    "io.modelcontextprotocol/clientCapabilities": {}
  }
}
```